Consider a credential tied to workspace A and a provider block that names workspace B. On the Claude API, the beta Anthropic Terraform provider does not switch to B. It stops, because the credential determines the workspace and the two disagree. B would be used in only one case, available from provider 0.2.0: the credential is an API key, other than an Admin API key, with no workspace scope. The optional setting that names B is `workspace_id`.